Tomás adapts an unattended review agent for his team's repository at `/srv/app`. He spots what looks like a typo, two slashes at the start of a permission rule, and trims it to one. On the next run the agent cannot open a single file.

The double slash was deliberate. The Claude Cookbook's scheduled repository reviewer, written with the Claude Agent SDK for Python, scopes its Read grant in `ClaudeAgentOptions` like this:

```python
allowed_tools=[f"Read(/{repo}/**)", "Glob", "Grep"],
permission_mode="dontAsk",
```

Because `repo` is an absolute path, the rule renders as `Read(//srv/app/**)`. With a single leading slash, the rule anchors at the settings source instead of the filesystem root and matches nothing. Since `dontAsk` denies anything not pre-approved, every read is then denied. Tomás should restore the `//` form. The `Glob` and `Grep` entries are bare grants that approve the whole tool, so the reviewer confines them separately with a `PreToolUse` hook.